**The `modelPricing` managed setting**

`modelPricing` is a managed setting that Claude Code added in version 2.1.243 (August 25, 2026). With it, cost figures were calculated from an organization's contracted per-model rates and its discount multiplier in place of list price. Three places used those figures: the `/cost` command, the status line, and the cost numbers in telemetry.